**Claude Tag has no monthly limit until one is saved**

Claude Tag starts without a monthly spend limit of its own. One exists only after someone saves it in claude.ai. Check the Claude Tag spend limit before you turn Claude on in a newly connected Slack workspace, for example before applying an `anthropic_beta_claude_tag_slack_workspace` Terraform resource that enables Claude. That resource calls the Claude Tag API, which is in beta and available to Claude Enterprise organizations only.